After a few weeks of letting Claude sign in to a fabric supplier, a ticketing site, and a library account, costume designer Noor has lost track of which passwords she handed over. She scrolls through old chats looking for clues.

There is a single list for this. Claude's saved logins, in beta and rolling out gradually on Pro, Max, and Ultra plans in the US, are managed like so:

1. Go to Settings > Capabilities > Saved logins.
2. Select the login.
3. Switch between "Ask every time" (she approves each sign-in with her passkey) and "Always allow" (Claude can sign in without asking), select "Update password," or select "Remove."

The list doesn't replace a password manager, since she can't view or export a saved password. It is also visible only while she's in the US.